**My validator requires every outgoing event type to start with `user.`**

*I put a guard in our Claude Managed Agents client that throws unless `type` begins with `user.`. My reasoning was that anything the app sends counts as coming from the user. A colleague says that's too strict. Is it?*

Your colleague is right. An application can send six event types to a session, and the prefix covers only five: `user.message`, `user.interrupt`, `user.tool_confirmation`, `user.custom_tool_result` and `user.define_outcome`. The sixth is `system.message`, which appends privileged system-level context for the current turn and every turn after it. Your guard would block it. An explicit list of the six names works better than a prefix test. Note that `system.message` is model-gated, so the agent's primary model must support it or the event is rejected.